Every model call from a ski-rental booking agent fails, and the proxy log shows that it rejects a field holding the text `cma-server`. The developer looks for a switch to remove the field. None exists: a self-hosted Claude Managed Agents server sends `metadata.user_id` with every model call and it can't be turned off, so a provider or proxy that rejects it makes every call fail. The proxy has to accept the field.

The value itself can change. `inference.metadata.user_id` (`CMA_INFERENCE__METADATA__USER_ID`) sets one identifier in place of the default label `cma-server`, and the startup log prints it. The setting applies to the `anthropic` and `foundry` providers, and to `gateway` with `format: anthropic-messages`.

```yaml
inference:
  metadata:
    user_id: "ski-rental-prod"
```